**Receiving shared screens as well as video from Zoom**

A backend that wants both video and shared screen content needs a subscription for each, since subscribing to one does not cover the other. Video has media flag 2 and msg_type 15; screen share has media flag 4 and msg_type 16. The Zoom Plugin's zoom-rtms skill, in the anthropics/knowledge-work-plugins repository, records this behavior of Zoom Realtime Media Streams (RTMS) among its key learnings as "Screen Share is SEPARATE from Video".